# `disableConfigDeprecationWarnings` and the October 7, 2026 cut-off

`disableConfigDeprecationWarnings` is a boolean Claude Desktop configuration key that hides configuration deprecation warnings, with one exception. The configuration forms deprecated in v1.40609.0 (2026-08-27) were accepted until October 7, 2026, 12:00 PM Pacific Time. From September 10, 2026, users saw an in-app warning, and this key could hide it. A final reminder appeared in the 24 hours before the cut-off, and the key had no effect on that reminder.

```json
{
  "appearance": {
    "disableConfigDeprecationWarnings": true
  }
}
```